The Bedrock Mantle client first appeared in version 0.28.0 (2026-04-07) of `@anthropic-ai/bedrock-sdk`, Anthropic's TypeScript SDK for Amazon Bedrock. The next release, version 0.29.0 (2026-04-23), changed the Mantle client so that it used the auth header. Each of these changes was the only feature listed for its release.